Qonto's operator agent takes the high-frequency work in the Qonto app. According to Anthropic's case study, it routes each request to a specialized agent scoped to that task, which handles it end to end. A customer running payroll drags 15 or 20 pay slips into Qonto, and the agent prepares them all in what Qonto calls a "bulk transfer," ready for one final review before everything sends. For invoicing, the customer drops in a CSV of clients and the agent drafts every invoice.